# Troubleshooting entry: a Claude Code hook is missing from `/hooks`

**Symptom.** You defined a hook, but the `/hooks` command, which lists the active hook configurations in a Claude Code session, does not show it.

**If you saved only moments ago.** The view can lag behind the edit. When `/hooks` still shows the old definition a few seconds after you save, run `/hooks` a second time to refresh it.

**Cause 1: the hook lives in its own file.** A standalone hooks file is not read for project or user configuration. Move the definition under the `"hooks"` key of a settings file such as `settings.json`.

**Cause 2: `matcher` is an array.** The `matcher` field, which names the tools a hook applies to, must hold a single string. Claude Code reports an array as an invalid setting in two places: at the start of an interactive session and in the output of `claude doctor`. The damage can spread beyond one entry. When the array sits under `PreToolUse`, `PermissionRequest`, or `PreSkillShellCommand`, every other hook in that file fails to load too, so several missing hooks may share this one cause.

**Cause 3: the hook belongs to a skill nobody has invoked.** A hook declared in a skill's frontmatter stays out of `/hooks` until you or Claude invoke that skill in the current session. Invoke it, or ask Claude to, and then run `/hooks` again. If the hook remains absent, consider frontmatter that didn't parse or one of the limits on skill hooks.

**If the hook now appears but never fires.** Check the matcher, and if the hook still does not fire, watch evaluation as it happens. Start a session with `claude --debug` and trigger the tool call.